**Anthropic's sales team and the self-serve alternative**

Anthropic's sales team, reachable through the Contact sales page on claude.com, can provide resources in two situations: when a customer needs custom support with the Claude API, and when a deployment is large and complex. The same page points to a second route for anyone who wants to get started now. Those customers are directed to explore Anthropic's self-serve plans instead of going through sales.